**Nothing confirms that a turn was stored**

Claude's reply looks like a normal message whether or not the Messages API kept that turn on the server, and no part of the response reveals which happened. An application therefore cannot discard its history after sending it. It records each user message and each reply from Claude, and it includes, in its first version, the code that replays the whole conversation in a fresh create request. Under message threads (beta), this makes the application the source of truth.